**Routing by difficulty and the prompt cache**

A coding agent might send file summaries to a less expensive Claude model and planning to a stronger one, changing the model within its own transcript. Each change starts from nothing that the other model cached, because a Claude API cache entry can be read only by the model it was written for. No system message or beta header works around this. Delegation avoids the loss: the main conversation never changes model, and the summaries go to a subagent, a separate worker that runs on the cheaper model.